**The cache keeps missing and nobody knows why**

A real estate chatbot uses prompt caching on the Claude API, which reuses a cached prompt prefix from a recent request to cut time and cost. After a release, the savings disappear. The developer dumps consecutive requests to text files and compares thousands of lines by eye, hunting for whatever differs.

Cache diagnostics on Claude Platform performs that comparison. It compares a request with your previous one and reports where the prompt prefix changed, in order to explain cache misses.

With the location of the change in hand, the developer knows which part of the request-building code to inspect. If the report points at the system prompt, for example, he can check whether the release began inserting something there that varies between requests, and then keep that part stable.